A bioinformatician recomputes surface values for a few reference proteins and gets numbers that do not match the published table. He suspects his settings differ. The Binder Gauntlet back-tests (`binder-gauntlet/backtests.md`, in the anthropics/life-sciences repository) state how their developability descriptors were computed: with Biopython, from the sequence and, where one exists, from a structure.

For the structure-based values, solvent accessibility was calculated by the Shrake–Rupley method with a 1.4 Å probe, using protein heavy atoms only. He should check the method, the probe size and the atom selection against those three settings. He should also check which proteins have structures at all, since 18 of the 24 references do, and remember that antibody Fab chains were cut to the Fv. All values on the page are computed, and no reference protein was assayed for it.